Reviewing a teammate's pull request for a Windows meeting app, a senior engineer finds three recording callbacks with nothing in them and asks what they are for. They come from `IMeetingRecordingCtrlEvent`, the recording listener interface of the Zoom Meeting SDK. The partner-built Zoom plugin (anthropics/knowledge-work-plugins) explains that `onCustomizedLocalRecordingSourceNotification(ICustomizedLocalRecordingLayoutHelper*)` is used for the recording layout in a custom UI. The other two concern smart recording: `onEnableAndStartSmartRecordingRequested(IRequestEnableAndStartSmartRecordingHandler*)` is the smart recording request, and `onSmartRecordingEnableActionCallback(ISmartRecordingEnableActionHandler*)` is the smart recording enable action. The plugin's own local recording example overrides all three with bodies that contain only a comment, so the teammate's code follows it:

```cpp
void MeetingRecordingCtrlEventListener::onSmartRecordingEnableActionCallback(
    ISmartRecordingEnableActionHandler* handler
) {
    // Smart recording enable action
}
```